Access to MCP tunnels is required to set up a new tunnel. It matters after a leak on a research preview MCP tunnel in claude.ai that you archived, since archiving is permanent. When you contact your Anthropic account team at the end of that response, also ask for access to MCP tunnels if the tunnel's page showed no banner.